A volunteer coordinator at a food bank, Marcus is ready to let Claude look up shift schedules in his Google account. Before linking it, he is curious how his emails and files are protected once Claude fetches them. The feature he is about to use is Claude's set of Google Workspace connectors, covering Gmail, Google Calendar, and Google Drive, available to all users on Claude and Claude Desktop.

Data handled through these connectors is encrypted in two states: at rest, meaning while it is stored, and in transit, meaning while it moves between systems. What Claude retrieves is stored on Anthropic servers and retained with the chat it belongs to, so Marcus can remove that retrieved data by deleting the chat.